A technical writer's agent must never modify the `generated/` folder, so Priya put a path check in her approval function. After she switched the agent to accept edits automatically, files in that folder changed and her check never ran.

Her function is the `canUseTool` callback of the TypeScript Agent SDK, and the SDK calls it only when permission evaluation resolves to a prompt. Two kinds of approved calls run without it:

- a call that an `allowedTools` entry or a settings allow rule approves
- a call the permission mode approves, such as a file edit in `acceptEdits` mode

Priya's edits fall in the second group. The check belongs in a `PreToolUse` hook, which runs for these pre-approved calls too. She moves the folder test there and keeps `canUseTool` for the requests that still need a prompt.